**Sentinel wrapping in SEP-2243**

Sentinel wrapping is the encoding that SEP-2243 (HTTP Header Standardization for Streamable HTTP Transport) chose for tool parameter values mirrored into HTTP headers. SEP-2243 is a Model Context Protocol (MCP) proposal created 2026-02-04 and now Final. The encoding covers values that cannot safely be sent as plain ASCII: non-ASCII characters, leading or trailing whitespace, and control characters. Such a value is Base64-encoded and placed between a prefix and a suffix, in the usual header for that parameter:

```
Mcp-Param-{Name}: =?base64?{value}?=
```

The SEP records the design as accepted, and the current MCP specification holds the authoritative requirements.